A data engineer wants a scheduled job to call Zoom for her own company's account at 3 a.m., when nobody is around to click "allow". The `zoom-oauth` skill of the Zoom plugin for Claude (anthropics/knowledge-work-plugins) recommends Account Authorization for backend automation on your own account. It uses a Server-to-Server app and the grant type `account_credentials`:

```bash
POST https://zoom.us/oauth/token?grant_type=account_credentials&account_id={ACCOUNT_ID}

Headers:
Authorization: Basic {Base64(ClientID:ClientSecret)}
```

No user interaction is involved, which suits an unattended job. She may already know the pattern under its industry names, which the skill lists as Client Credentials Grant, M2M (Machine-to-Machine) and two-legged OAuth, meaning only client and server take part. Despite the first of those names, the value Zoom expects here is `account_credentials`; the skill assigns `client_credentials` to the chatbot use case.